**Q: Our team prototyped an agent in another language and wants to port it to Go. What does Anthropic's Go library actually cover today?**

The Claude API Go SDK covers two things: the Claude API itself, and tool use through `BetaToolRunner`. As the name signals, that tool use support is in beta, so treat it as a beta feature when you plan the port.

The gap is the Agent SDK, which is not yet available for Go. If your prototype was built on the Agent SDK, there is no Go counterpart to move it onto for now. What you can write in Go are direct Claude API calls and beta tool use with `BetaToolRunner`.